An engineering simulation product lets Claude launch a stress analysis that runs for minutes. The developer worries that an HTTP request to the Claude API would have to hang open for the whole run.

Async tools on the Messages API avoid that. The application answers the analysis call at once with a `tool_result` that has `status: "running"`. When Claude has nothing else to do or say, it calls `wait`, the wait tool that the application declared in `tools`. That response completes the request.

The application then leaves the `wait` call unanswered until the analysis finishes, and no API request is open during that time. When the job is done, the application sends one `user` message with two `tool_result` blocks: one that answers `wait`, and one that gives the outcome for the analysis call.